When a support team wants to know why its AI agent stopped on a conversation, which tools it called along the way, and what was approved or gated, it can look these up from Claude if its helpdesk is Richpanel. Every tool call on the conversation is included. Richpanel summarizes the capability as "See why the AI did what it did" and offers it through the Richpanel AI connector.